**Granting access to usage and cost data on Claude Platform on AWS**

Reading usage or cost figures through the Usage and Cost Analytics API on Claude Platform on AWS requires an IAM grant made at the account level. A workspace ARN accomplishes nothing here; the statement's resource should be `Resource: "*"`. A caller of `GET /v1/organizations/analytics/cost` needs `ListAccountCost`, while a caller of `GET /v1/organizations/analytics/usage` needs `ListAccountUsage`. Both names belong to the `aws-external-anthropic` namespace.